**Can I get admins and developers from the organization user list in one request, or is it one role per call?**

One request covers both. The `roles[]` query parameter of the Claude API's List Users endpoint (`GET /v1/organizations/users`) filters to users whose `role` equals one of the values you supply. It is repeatable, and the values are OR'ed together, meaning a user who matches any of them is included. The query string looks like this:

```
/v1/organizations/users?roles[]=admin&roles[]=developer
```

That returns members who are admins as well as members who are developers. The accepted values depend on organization type. `admin` and `developer` work for Console and API organizations, while Claude Enterprise organizations accept `user`, `owner`, `primary_owner`, `membership_admin` and `managed`.